Creators and marketing teams who have a creative brief and want videos, images, or ads made from it are the audience for Higgsfield AI. The product appears on the Claude Marketplace marked "Powered by Claude," where it is presented as a platform for AI creative production that serves agencies and filmmakers as well as marketing teams.